**Q: How does the enterprise-search plugin get from my question to actual searches? Steps, please.**

The search-strategy skill in Anthropic's enterprise-search plugin (GitHub repository anthropics/knowledge-work-plugins) calls this query decomposition and lays it out in three steps.

1. Identify the query type. The question is classified, for example as Decision, Status or Document, and that classification determines the search strategy.
2. Extract the search components: keywords, entities, intent signals, constraints and negations.
3. Generate sub-queries per source. Each available source gets one or more targeted queries.

For "What did we decide about the API migration timeline?", the skill's example ends with a semantic and a filtered search in chat, a semantic search in the knowledge base, and a text search in the project tracker.